**What did "migrating" a group mean in MCP's SEP-1302? Sounds heavy.**

It was light. In SEP-1302, the proposal created on 2025-08-05 that formalized Working Groups and Interest Groups in Model Context Protocol (MCP) governance, migration meant that an existing group acknowledged the SEP and the expectations that applied to it, along with the methodology for a possible eventual retirement. For some groups the suggestion was immediate retirement instead. The plan was also meant to be checked with the people involved: once the SEP was approved, each group could be pinged to confirm it was on board. The SEP has since reached Final status and is preserved as a record of the design as accepted, without later changes.